Priya is designing a database table to mirror the storage buckets registered to her Anthropic organization, and she needs to know which columns to create.

The example response of List External Storage, the beta Claude API endpoint `GET /v1/organizations/external_storage`, shows what an entry in its `data` array looks like:

```json
{
  "id": "estrg_01SDCCSbTxrXDpWc1phhtcfK",
  "created_at": "2024-10-30T23:58:27.427722Z",
  "display_name": "display_name",
  "provider_config": {
    "account_id": "111122223333",
    "bucket_name": "acme-safety-retention",
    "region": "us-east-1",
    "type": "aws"
  },
  "setup_template_version": "2",
  "status": {
    "type": "pending_configuration"
  },
  "type": "external_storage",
  "updated_at": "2024-10-30T23:58:27.427722Z",
  "user_profile_id": "uprof_01SDCCSbTxrXDpWc1phhtcfK"
}
```

In this example the `id` starts with `estrg_`, the `user_profile_id` starts with `uprof_`, and `type` is `"external_storage"`. Priya should note that `status` and `provider_config` are nested objects, while `created_at`, `updated_at`, `display_name` and `setup_template_version` are strings.